**Why global cache scope and token-efficient tools are missing on gateway sessions**

Global cache scope and token-efficient tools are first-party-only optimizations, and the Claude Code CLI leaves them off when a developer connects through the Claude apps gateway. The cause is on the client side, not a missing entry in an operator's list. No such list is needed: whatever beta values the CLI does send, the gateway passes along to each upstream model provider as `anthropic-beta` values, which spares the operator from keeping a beta allowlist.